**Q: I keep seeing `program_error` on Managed Agents workflow runs. I assume the workflow's code has a bug?**

That's only one of three possibilities. In Claude Managed Agents dynamic workflows (beta), a run ends with `result.error.type` set to `program_error` when the workflow failed in any of these ways:

1. Its code failed.
2. It let a failure on one of its threads, or in creating one, end the run.
3. It broke a rule for workflows that is not a limit.

The second case can start with a dependency such as the model, an MCP server or credentials making a thread fail. So `program_error` alone can't tell you whether the workflow's own code or a dependency was at fault. Dependency failures appear as `session.error` on the failing thread's stream, which is worth checking.